**Program Status Protocol (OSC 7501) in Claude Code**

The Program Status Protocol, identified as OSC 7501, lets a terminal display the state of Claude Code while it runs. Support for it arrived in Claude Code 2.1.295 on October 8, 2026. Three states can be shown: Claude Code is working, it is waiting on the user, or it is done. The display depends on the terminal, because only terminals that implement the protocol can show these states.